Sharing a Claude Managed Agents run with a teammate can be done through its trace link, which has two variable parts. The first depends on the API key: keys in the Default workspace use `default`, while keys in another workspace use that workspace's ID in the same position. The second is the session's identifier, available in Go as `session.ID`. Put together for the Default workspace, the format string is `https://platform.claude.com/workspaces/default/agents/sessions/%s`, with `session.ID` filling `%s`.